A reader who needs only the short version of a company policy finds a 1-2 sentence direct reply at the top, under Quick Answer. Below it come Details, then Exceptions / Special Cases, then Who to Contact, which names the person or team for questions beyond what is documented. The last part, titled Source, gives the document name, page or section. This markdown layout, headed `## Policy: [Topic]`, is the output template of the policy-lookup skill in Anthropic's human-resources plugin.